# Design note: steering Claude in the Claude Desktop Code tab

The Code tab of Claude Desktop gives you several ways to direct Claude, and they differ in how much they disturb work in progress.

The standing control is the *permission mode*, which sets how much autonomy Claude has. Claude reads project files, makes changes, and runs commands based on it. There are two places to set it: the mode selector in the row under the prompt box, and the **Permission mode** option in the prompt box's **+** menu. The model picker is toward the right end of that same row.

For redirecting Claude at any point during a task, there are two actions with different timing:

| Action | Effect on the running action | When it takes hold |
|---|---|---|
| Click the stop button | Interrupted | Immediately |
| Type a correction and press **Enter** | Keeps running | Claude reads it as soon as the action completes and adjusts before its next step |

The stop button fits when the current action should not continue, and a typed correction fits when only the following steps need to change.

A *side question* is for asking without redirecting. It uses the session's context and leaves the session on course.

Deciding which control to use is easier when you can see the work, so the chat, diff, browser, terminal, and file editor panes can be placed side by side. To give Claude more to work with, click the **+** button next to the prompt box, which leads to file attachments, skills, connectors, and plugins.